A software firm sells a field-service scheduling agent to customers on different clouds. The agent has Claude reason about a repair job and call calendar tools, and the firm asks whether it needs a reduced version for some deployments.

Thinking with tool use, in which Claude reasons inside a loop of tool calls and results, is stable on all of these platforms:

- Claude API
- Amazon Bedrock
- Amazon Bedrock (bedrock-runtime)
- Claude Platform on AWS
- Claude Models on Google Cloud (Anthropic managed)
- Claude Models on Google Cloud (Google managed)
- Microsoft Foundry

The feature is also eligible for zero data retention (ZDR), with restrictions that apply to Covered Models. Supported models include `claude-opus-5-6`, `claude-sonnet-5-6`, and `claude-haiku-5-5`. The agent's loop returns each assistant message whole, with its `thinking` and `redacted_thinking` blocks in their original order, alongside the tool results.